**Q: New admin here. People say our organization is the "Controller" on our Claude Team account. What does that actually let us decide?**

On a Claude for Work account (Team or Enterprise plan), "Controller" is the role that Anthropic's Commercial Terms of Service give the customer over the data its Users submit. Two decisions come with it. First, membership: your organization controls who can be a member of its team. Second, data use: your organization gives Anthropic the instructions for how submitted data can be used. Anthropic, as Processor, follows those instructions and processes the data only to provide the Claude service. The Controller may also access and export the data that Users submit.